On Thursday, a translator at a subtitling-and-dubbing agency asks what happened to the conversation she had with the glossary agent on Tuesday afternoon. The backup was taken Tuesday morning and restored on Wednesday, so the live system has no trace of it. The developer is also about to remove a leftover database that he doesn't recognize.

He should leave it alone for now. A restore of self-hosted Claude Managed Agents discards everything that clients wrote since the backup started from the deployment in service. The database whose name ends in `_upgraded`, however, still holds what clients wrote between the backup and the restore, which is exactly the window the translator is asking about.

Deleting `_upgraded` is permanent. It should stay until he is sure that nobody needs those records, and the translator's question shows that this point hasn't arrived.